**Q: Need three more controls on a `ZoomMtgEmbedded` client: share screen, record to the cloud, change someone's name. Method names?**

Zoom Meeting SDK Web Component View covers screen sharing and cloud recording with a start and stop pair each, and renaming with a single call. Sharing uses `startShareScreen()` and `stopShareScreen()`. Cloud recording uses `startCloudRecording()` and `stopCloudRecording()`. To rename a user, call `rename()` with the `userId` first and the new name second. The Component View skill in the partner-built Zoom plugin (anthropics/knowledge-work-plugins) awaits all five methods:

```javascript
await client.startShareScreen();
await client.stopShareScreen();

await client.startCloudRecording();
await client.stopCloudRecording();

await client.rename(userId, 'New Name');
```